Back from two weeks away, a bakery owner opened Claude with no particular number in mind. She typed a loose question about where her shop stood overall.

Broad questions like hers are what the `business-health-check` skill is meant for. The skill belongs to the "[Retiring] Intuit QuickBooks" plugin in the Claude marketplace, and its description cites requests such as "how's my business doing?" and "give me the big picture". In response, it synthesizes a QuickBooks business health briefing, pulling together multiple reports from the Intuit QuickBooks app instead of relying on one.

The plugin's connector is on a timeline: it leaves the directory on Dec 22, 2026 and stops working in January 2027. To keep QuickBooks in Claude, she would connect Intuit QuickBooks and move her skills over.